After moving a concert venue's assistant to the hosted setup, a developer notices that proposed ticket changes no longer pop up as cards on their own. In the merchant agent from anthropics/commerce-agents, this comes from the `stage_shows_preview` setting in `merchant_agent/config.py`. It is on by default, and while it is on, the `stage_*` tools that record proposed changes also emit the `change_preview` card, through the same runner that `present_change_preview` uses (`MerchantToolExecutor` in `merchant_agent/executor.py`).

The MCP server turns the setting off because its executor events do not reach the operator. The hosted agent instead calls `present_change_preview` to display the card. That tool also shows an earlier change again, which helps when the box office manager wants a second look. However the card appears, showing it marks nothing approved.